Does a job that touches two Claude Enterprise APIs need two keys? It doesn't, because one Enterprise Admin API key accepts scopes from more than one API. A monthly report that combines token usage figures with members' spend limit increase requests, for example, could run on one key with two scopes selected: `read:analytics` for the usage reports and `read:spend_limits` for the requests.